A Claude Free or Claude Pro user who wants everything tied to their account removed needs more than conversation deletion, which leaves data like projects and account information in place. The step that clears all associated data is deleting the Claude account. It cannot be undone: neither the conversations nor the account can be brought back afterward.